**My team shares a lot of Claude artifacts, and I keep losing track of what other people have made. Is there somewhere to browse them?**

Yes. Anthropic announced a new Explore page for Claude artifacts that helps your team find what coworkers share. The product update is titled "Find and build on artifacts your coworkers share," so the aim goes beyond locating an artifact: once you find one that a colleague shared, you can build on it.

The same update also includes a public page for ideas. That gives two places to look. The Explore page helps a team discover its coworkers' shared artifacts, and the public page is there for ideas.